All the streams on a Claude apps gateway replica are lost if that replica exhausts its memory, because it gets killed. Overload can cause this even with the default limit of 256 concurrent upstream requests. Requests beyond the limit queue in the gateway process with their request bodies retained, and streaming requests consume memory too. The guard against this is the container's memory allocation, which should match the peak count of open requests and be watched whenever the limit is changed.